For a sensitive repository that warrants deep security analysis of its pull requests, a workflow can trigger on `pull_request` with `types: [opened, synchronize]` and grant `contents: read`, `pull-requests: write`, `security-events: write` and `id-token: write`. Teams that want to see progress visually can enable an optional setting, which the example leaves commented out. The Claude Code Action solutions guide calls this workflow Security-Focused PR Reviews.

```yaml
# Optional: Add track_progress: true for visual progress tracking during security reviews
# track_progress: true
```